**Q: Our token endpoint is on auth.example.com, but I'd like to enter an issuer on a different host in Claude Tag's Connect an authorization server dialog. It refuses. Is there a way around this?**

No. When you connect an authorization server through Claude Tag's **Federated agent access**, the **Issuer URL** field takes either an HTTPS URL on the same host as the token endpoint, or nothing at all. Otherwise you see "The issuer URL must be an https URL on the same host as the token endpoint. Leave it empty to use the token endpoint as the audience."

The token is only ever presented to that server, so its audience, the value naming who the token is for, must name that server. With `https://auth.example.com/oauth2/token` as the endpoint, `https://auth.example.com` fits the rule.